**`client.checkSystemRequirements()` in Component View**

`client.checkSystemRequirements()` checks browser compatibility in an app that uses Component View, one of the two views of the Zoom Meeting SDK for Web alongside Client View. The returned object has three properties to read: `video`, `audio` and `screen`, which tell whether video, audio and screen share are supported. This example comes from the browser-support reference in the Zoom plugin for Claude (`anthropics/knowledge-work-plugins`):

```javascript
// Component View
const requirements = client.checkSystemRequirements();
console.log('Video supported:', requirements.video);
console.log('Audio supported:', requirements.audio);
console.log('Screen share supported:', requirements.screen);
```